**Q: Quick check on memory paths in Anthropic's Terraform provider: they're case-sensitive, so `/Notes.md` and `/notes.md` are different paths, yes?**

Yes, paths are case-sensitive. In the `anthropic_beta_bedrock_memory` data source, the read-only `path` attribute is a String giving the memory's hierarchical path within its memory store, for example `/projects/foo/notes.md`. A memory is the text document stored at that path.

Three further rules apply. A path always starts with `/`. It is unique within a store, so no two memories in the same store share one. Its maximum length is 1,024 bytes. A memory's path can change, while its ID (`mem_...`) stays the same.